**Claude just answered with a `tool_use` block inside a message thread. What should the first message of my next request be?**

A `user` message holding the `tool_result` blocks that answer the `tool_use`. On a continue request of a message thread (Messages API beta, header `message-threads-2026-08-12`), the new messages usually start with a `user` message: either those tool results or the user's next turn.

Leave out the assistant response that contained the `tool_use`. Stateless code would send it back, but the thread already has it, and a continue request that starts with the previous response returns an error. The rule is never to send a message the thread already holds. Still save that reply in your own copy of the conversation, because a replay after `thread_not_found` needs the full history.